**Decision guide: which Claude account to use for connector sign-up work**

Launching sign-up from your connector (the **Continue with Claude** dialog box, part of signing in with Claude, in beta on Claude Platform) involves two jobs with different account needs.

**Finding the connector in the Claude Console and requesting review.** One Claude account must hold two roles at once: the Admin role in the Console organization, and a role that manages the listing in the claude.ai organization that owns it. If that organization is on a Team or Enterprise plan, pick an Owner or Primary owner. Don't pick a claude.ai Admin, since that role can't manage listings, and treat a custom role as uncertain, since it might not work. When this person requests the review, they should be in the organization's default workspace in the Console, because a request from any other workspace fails.

**Running the test.** Any Claude account that can add connectors qualifies, but Free, Pro, Max, and Ultra accounts are the better choice. A Team or Enterprise account might have the test blocked, or might add the connector for everyone in its organization. The account's email address must be new to your product so that the test creates an account, and the browser must be logged out of your product.

**When the two accounts differ.** An Owner on a Team plan suits the first job and is a risky choice for the second. That person can select **Copy test link** from the connector's row menu and have it opened as the tester account.

**After the test.** Remove the connector from Claude, delete the account that the test created in your product, and log out.